Getting a host accepted is no proof that a secret will ever be sent there. An administrator can list a GitHub host on a Claude Tag Bundle credential, and the beta Claude Tag API (Claude Enterprise organizations only) takes it. Yet in an Anthropic-hosted environment, neither calls to GitHub nor calls from Claude's fetch tool get the credential. Both belong to the requests that domain entries don't cover, and credentials skip those requests whatever `allowed_hosts` contains.